To deploy the Claude Office add-in to Excel, Word and PowerPoint with an organization's own cloud settings, an admin needs a manifest file that carries those settings. They are supplied on the command line as `key=value` arguments: `gcp_project_id=<value>` and `gcp_region=<value>` are among the Vertex keys, and `auto_connect=0` shows users the prefilled connection form first. The arguments come after the host `office` and the file name `manifest.xml` in a call to the claude-for-msft-365-install plugin's `build-manifest.mjs` script:

```bash
node "${CLAUDE_PLUGIN_ROOT}/scripts/build-manifest.mjs" office manifest.xml \
  gcp_project_id=<value> \
  gcp_region=<value> \
  auto_connect=0 \
  ...
```